**`client.beta.files.list`: which arguments narrow it to a single Managed Agents session, and is every entry safe to download?**

Pass the session ID as `scope_id` and include the Managed Agents beta string in `betas`. The entries are in `files.data`. With the TypeScript SDK:

```typescript
const files = await client.beta.files.list({
  scope_id: session.id,
  betas: ["managed-agents-2026-04-01"],
});
for (const f of files.data) {
  if (!f.downloadable) continue; // mounted files are listed too
  const resp = await client.beta.files.download(f.id);
}
```

On the second point, don't download everything blindly. Besides what the agent wrote to `/mnt/session/outputs/`, the list holds the input files you mounted into the session through `resources`. Check `f.downloadable` on each entry and skip it when the value is false, before calling `client.beta.files.download`.